**The goal in my project brief reads "Claude should route tickets well." My reviewer sent it back. What's wrong with it?**

Nobody can test "well." Success criteria for a Claude ticket routing system need to be measurable, with benchmarks, thresholds, and goals attached. Swap the vague sentence for statements that a report can confirm or reject, such as "fewer than 10 percent of tickets get reassigned after initial routing" or "at least 80 percent accuracy on our test set of edge-case tickets."

Also check who wrote the brief. These criteria should be worked out together with your support team, so bring the draft to them and agree on the metrics and numbers jointly before you resubmit it.